After a disconnect, a TypeScript Agent SDK application that reattaches to its session needs any pending permission requests delivered to its `canUseTool` callback once more. Sending the `initialize` control request to the running CLI again achieves this and also yields a fresh initialization result in place of the cached first-connect one. Because requests whose responses were lost are dispatched a second time, write the callback to handle a repeated request ID safely. On Claude Code v2.1.195 or later, the call is `reinitialize()` on the `Query` object.

```typescript
// q is the Query object returned by query()
const fresh = await q.reinitialize();
```